**Q: I believed breakpoints on inline tool definitions were extras that sit outside the per-request allowance. True? And can a deferred one have its own?**

No on both counts. With the `inline-tools-2026-09-15` beta header on the Claude Messages API, a tool defined by value can be marked with `cache_control`, the field that sets a prompt cache breakpoint. That breakpoint counts toward the request's breakpoint limit like any other.

You have two possible places for it: on the `tool_addition` block, or inside the `definition` that the block's `tool_definition` wraps. Pick one, because setting it in both isn't allowed. A deferred definition, one declared with `defer_loading: true`, can't carry `cache_control` at all.